**One MCP server, several protocol versions**

Oleg sells a project-tracking connector to small architecture firms. His customers update their software at different times, so he has been planning a separate deployment for each protocol edition and dreads maintaining them all.

The Model Context Protocol (MCP) permits a simpler arrangement: clients and servers **MAY** support multiple protocol versions simultaneously. This is a permission, not a requirement, so an implementation that supports one version is also allowed.

In version `2026-07-28`, every request names its version in the `io.modelcontextprotocol/protocolVersion` key of `_meta`, and the server accepts or rejects each request independently. Oleg's single server can accept the versions it supports, report them through the `server/discover` RPC, and answer others with an `UnsupportedProtocolVersionError`. For customers on `2025-11-25` or earlier, which are handshake-based revisions, he should follow the specification's Backward Compatibility guidance.